The Revnu connector gives Claude a way to pass go-to-market work to another agent. That agent is Revnu, an AI growth agent. According to its listing in the Claude marketplace, Revnu works like a growth hire or a marketing team for a business. Claude's part in the arrangement is to hand the job over, and Revnu's part is to carry it out.